**`io.github.*` names in the MCP Registry**

The `io.github.username/*` and `io.github.orgname/*` name formats are the namespaces tied to GitHub-based authentication on the official Model Context Protocol (MCP) Registry, which is currently in preview. A publisher who authenticates through GitHub MUST give the server a name of one of these two forms in `server.json`, using either a GitHub username or an organization name after `io.github.`. A server published by the user `alice` could be named:

```text
io.github.alice/weather-server
```